If Claude asks for a click at (1200, 800) on a full-resolution screenshot from certain Macs, the pointer should go to (600, 400) in logical screen coordinates. The alternative is to shrink the capture by 2x before it is returned to Claude, which removes the mismatch at the image stage. An application built on the Claude API computer use tool picks one of these two corrections whenever it runs on a macOS Retina display, where screenshots are captured at a device pixel ratio of 2.